Suppose a script tries to sign out a Claude Enterprise member using a parent-organization key that isn't bound to a single organization. The result is 401, the same status given for an absent, invalid, or deleted key. A key without `write:members` produces 403 instead, and an ID matching nobody in the organization produces 404. All three statuses come from the Admin API's member sign-out endpoint, `POST /v1/organizations/users/{user_id}/sign_out`, which is in beta.